A sales engineer belongs to both the Sales and Engineering groups in her company's Claude Enterprise organization. The groups have different feature access and different spending caps. Before the Claude Cowork rollout, her admin wants to know which group wins.

Permissions and spending follow different rules. Roles in role-based access control (RBAC) are additive, so a user in multiple groups gets the union of permissions. If only the Engineering role includes Claude Cowork, the feature for delegating multi-step work, she has it.

Spend limits don't add up that way. When a user is in more than one group with a limit, one org-wide setting decides whether the higher or the lower group limit applies. That setting is "Member limit from groups", found under Spending defaults in Organization settings > Usage. The admin picks higher or lower there, and the choice covers the whole organization.